Nadia, a technical writer, has just linked Claude to her team's knowledge service. She opens a chat to draft release notes and can't see how to pull the service's material into the conversation.

After a remote MCP (Model Context Protocol) server is connected through a Custom Connector, its resources and prompts become available in Claude conversations through an attachment menu. Nadia clicks the "Add files, connectors, and more /" indicator in the bottom-left corner of the message input area. She hovers over "Connectors", then moves the cursor over the server's "Add to" entry, which for the MCP example server reads "Add to Example Remote Server". Hovering there displays all resources and prompts the server offers. She selects the items to include, and they give Claude context from her external tool.